**Work item (self-hosted Claude Managed Agents)**

A work item is a session's entry in its environment's queue. Once the sandbox is stopped, an administrator force-stops it, which ends the worker's token for that session. In the Anthropic Python SDK, the call is under `client.beta`:

```python
client = Anthropic()

work = client.beta.environments.work.stop(
    "sesn_local_011CZkZAtmR3yMPDzynEDxu7",
    environment_id="env_local_01595EKxaaTTGwwY3kyXdtbs",
    force=True,
)
print(work.state)
```

Supply your own session and environment IDs, and confirm that the state is `stopped`. The call returns a `404` error for a deleted session.